**Q: I pasted `client.beta.memory_stores.memories` from a Python example into TypeScript. What's the right spelling there, and in the other languages?**

TypeScript uses camelCase: `client.beta.memoryStores.memories`. The namespace for memory calls in Claude Managed Agents memory stores (beta) is spelled differently from one SDK to another:

| SDK | Namespace |
|---|---|
| Python, Ruby | `client.beta.memory_stores.memories` |
| TypeScript | `client.beta.memoryStores.memories` |
| Java | `client.beta().memoryStores().memories()` |
| PHP | `$client->beta->memoryStores->memories` |
| Rust | `client.beta().memory_stores().memories()` |

The method names stay the same across these six languages: `create()` adds a memory, `update()` changes an existing one, and `retrieve()` fetches it. A full TypeScript call is `client.beta.memoryStores.memories.retrieve()`, and the PHP counterpart is `$client->beta->memoryStores->memories->retrieve()`. Java and Rust chain method calls with parentheses at each step.